An events company runs a vendor-scouting agent on Claude Managed Agents. It already looks things up online, though the developer never added that ability. Now she wants to exclude a spammy directory site and favor results near the venue's city, and she cannot see where such settings belong.

Web search is on by default in the Managed Agents agent toolset, and its settings go on that toolset's `web_search` entry. She sets `blocked_domains` there for the directory, or `allowed_domains` to search only chosen sites. The tool takes one list or the other, with bare domains such as `example.com`.

The same `web_search` entry accepts `user_location`, which localizes search results to a place.

This differs from the Messages API, where these fields go on a `web_search` tool in the request's `tools`. Managed Agents web search also comes without `max_uses`, `citations` or `cache_control`.